**Is a repeated `requires_action` just a duplicate event that I can dedupe away?**

Don't drop it without checking for an error nearby. In a Claude Managed Agents (beta) session with async tools, `requires_action` on an idle event means that a call waits on you. When you reply, the server starts to run the thread again, and an `exhausted` error from outside a model request (a `session.error` with `retry_status` type `exhausted`) can come at that point. If a call still waits on you, the thread goes idle with `requires_action` a second time.

The scripts stay open in that case. The answer or message that you just sent stays unread until the thread gets its next input.